FDA-Clinical-Protocol-Template.md is an asset of the clinical-trial-protocol skill in Anthropic's GitHub repository anthropics/healthcare. It is a suggested protocol format for Phase 2 and 3 trials funded by the National Institutes of Health (NIH) and run under an FDA Investigational New Drug (IND) or Investigational Device Exemption (IDE) application. Its Section 9, Statistical Considerations, includes 9.2 Sample Size Determination, 9.3 Populations for Analyses and 9.4 Statistical Analyses. Subsections of 9.4 include 9.4.1 General Approach and 9.4.2 Analysis of the Primary Efficacy Endpoint(s).